Alice Fong of Anthropic's corporate finance and strategy team advises finance teams new to Claude to start simple, for example by asking it to read and summarize a document, and then keep pushing the boundaries. Anyone unsure which Claude surface to use can just ask Claude, she says. Fong finds it most valuable on recurring workflows such as board cycles and monthly reviews, where project memory gets richer every pass. No elaborate stack is needed in her view: she runs almost entirely on Claude Cowork projects, Claude for Excel and the Google Suite Connector.